**Safety net when I can't guarantee `ANTHROPIC_API_KEY` is unset?**

*Linked billing, per-customer OAuth tokens, environment not fully under my control. What can I add to requests?*

Add three things to every Claude API request from that process:

- the `anthropic-user-profile-id` header, naming the user profile that the customer's Claude organization is connected to
- `billing_policy` with `bill_to: "user_profile"`
- the `user-profiles-billing-2026-10-01` beta header

The guard matters because some clients send the API key rather than the customer's access token, and a request authenticated by the key isn't limited to that customer. With the guard, such a request either fails or bills the customer that the header names. It's meant for processes where the key might sit beside a customer token. Linked billing is part of the Claude Platform OAuth beta.